**Hi! Our platform person is away and I inherited a half-finished restore of self-hosted Claude Managed Agents on Kubernetes. There are two Helm charts in the old archive. Do I deploy both now?**

Only the server chart for now. The sandbox chart waits until you've corrected the restored records and copied the `/workspace` files that you need. From the old archive's top directory, run:

```bash
helm upgrade cma-server kubernetes/server/chart --namespace cma-server -f cma-server-values.yaml --wait
```

Find out first whether the deployment uses autoscaling. If it does, this usual `helm upgrade` won't start servers that were stopped, and you need the two steps for autoscaled servers. An old release earlier than 0.16.0 also uses earlier service and command names from this step onward.